**Q: There's a row called "System tasks" in my `/tasks` list that I never created. What is it, and how do I look inside?**

That row groups the background work that Claude Code runs for itself. Claude Code 2.1.285, released on September 29, 2026, changed `/tasks` to fold this work under a single "System tasks" row.

To see the individual tasks, open the list, move to the "System tasks" row and press Enter:

```
/tasks
```

The tasks are folded, not removed, so pressing Enter on the row shows them. If you were used to seeing Claude Code's own background work listed in `/tasks` on an earlier version, this row is where it went.